At a game studio, all Claude API traffic from developer machines passes through a gateway named in `ANTHROPIC_BASE_URL`. The tools lead has just logged in with organization-admin rights and doesn't want that powerful token sent to the gateway.

Two steps in the `ant` CLI cover it. First, every command on the privileged profile (the named login, here `admin`) starts with `env -u ANTHROPIC_BASE_URL`, which removes the variable for that command:

```sh
env -u ANTHROPIC_BASE_URL ant --profile admin models list
```

Second, the profile has a stored address of its own. An existing profile retains the base URL from its first login, so after logging in he also points it at Anthropic's host:

```sh
ant profile set base_url https://api.anthropic.com --profile admin
```

The prefix deals with the address in the environment, and the config edit deals with the one saved on the profile.